The maker of a screenplay-feedback tool wants to know precisely which check is keeping the discount off his retries. He has been guessing, changing one field per deploy. His retries resend refused requests to another Claude model with the token from fallback credit, the beta Claude Platform feature (header `fallback-credit-2026-07-01`) that avoids paying to cache a conversation twice.

The API can name the cause directly. In a test request, he sends the token with this setting:

```text
mode: "best_effort"
```

He then reads `reason` in the response. When `usage.fallback_credit.status` is `not_applied`, `reason` names the check that failed, and a corrected retry can often still redeem within 5 minutes. This diagnostic call isn't free: the test request is billed, so he should expect it on the invoice.